The privacy-legal plugin's `cold-start-interview` skill, in Anthropic's claude-for-legal repository, instructs Claude to extract every commitment from the company's privacy policy. The categories it names are data categories collected, purposes, retention, third parties and user rights. The skill calls these commitments promises that the PIA skill needs to check against, because every privacy impact assessment (PIA) and data processing agreement (DPA) has to be consistent with the policy.